**What is the Spark plugin in the Claude marketplace?**

Spark is a plugin listed in the Claude marketplace that connects Claude to your inbox. Once connected, Claude can read, draft, triage and act on email, and the same connection covers calendars, meetings and contacts. The plugin works with Spark on macOS or Windows. How much Claude may do with a given account depends on the access level set for it in Spark Desktop, which can be read-only, triage or send.